**Which files is the MCP tunnel proxy allowed to read? I'm checking whether it has the CA private key. Claude Enterprise, Docker Compose.**

It doesn't have it. The proxy must not read the certificate authority (CA) key or the connect token, so the reference Compose file gives `mcp-proxy` three single-file, read-only bind mounts and nothing more: its config, its certificate and its key.

```yaml
    volumes:
      - {type: bind, source: ./config/mcp-proxy.yaml, target: /etc/mcp-gateway/config.yaml, read_only: true, bind: {create_host_path: false}}
      - {type: bind, source: ./data/tls.crt, target: /data/tls.crt, read_only: true, bind: {create_host_path: false}}
      - {type: bind, source: ./data/tls.key, target: /data/tls.key, read_only: true, bind: {create_host_path: false}}
```

When you adapt the file, keep this list to those three files rather than mounting the whole `./data` directory.